Data handling for programmatic tool calling follows from how the feature is built. Programmatic tool calling lets Claude call a developer's tools from code, and that code runs in code execution containers. Data for the feature is retained for up to 30 days. Consequently, programmatic tool calling on Claude Platform is not eligible for zero data retention (ZDR), even though its release status is stable.